The token service behind a concert-venue scheduling assistant is minimal. It signs JWTs and publishes its public keys at one internet-facing address, but it has no `/.well-known/openid-configuration` page. Its developers wonder whether they must build one before using those tokens with the Claude API.

They can skip that work by choosing the `explicit_url` mode of Workload Identity Federation (WIF) when registering the issuer:

```json
{ "type": "explicit_url", "url": "https://..." }
```

With this `jwks` value, Anthropic fetches the JWKS, the set of public signing keys, directly from `url`. It never connects to `issuer_url`, which serves only as a string compared against the JWT's `iss` claim and must still match it exactly. The mode fits an identity provider that serves no discovery document. It also fits one whose discovery document is internal-only while the JWKS is publicly reachable.